Lena manages tooling for a marketing team. She opened up the company's web properties with a wildcard, and Claude's sessions reach the blog and shop subdomains, yet the bare address of the main site is still not covered.

The cause lies in how `match.hosts` works in a Bundle Domain, the network rule that allows or blocks requests for a Claude Tag Bundle. An entry takes one of two forms: a plain hostname, or `*.` with a domain after it. The wildcard form reaches the hosts under the domain and stops there, so `*.example.com` does not include `example.com`.

Lena should send both entries in her request to Create Bundle Domain, the beta Claude API endpoint `POST /v1/organizations/claude_tag/bundles/{bundle_id}/domains`:

```json
{
  "action": {"type": "allow"},
  "match": {"hosts": ["example.com", "*.example.com"]}
}
```

The first entry handles the main site, and the second handles everything beneath it.